Jun edits videos for a skincare brand and has limited time to shoot replacements. Some of the brand's TikTok ads have been running for a while, and he wants evidence about which ones viewers have grown tired of.

The `tiktok-creative-fatigue` skill, part of the TikTok Ads Skills by PaidSync.ai plugin for Claude, finds TikTok ads that are wearing out. Its method is to compare each ad's first half with its second half on CPM, CTR (destination), frequency and cost per result. One further comparison has a condition attached: hook rate, which means 2-second and 6-second views, is compared from exports. Because Jun cares about how the opening seconds of his videos perform, he supplies TikTok Ads Manager exports so that the skill compares hook rate along with the other four measures.